# Briefing: What k12-check-for-understanding Keeps Out of View

**Subject.** The k12-check-for-understanding skill in Anthropic's k12-teacher-skills repository has Claude write two files for a math teacher: a student file holding a short formative check, and a teacher guide. Three of its rules limit what appears in those files and in the chat.

**Curriculum and research data.** The skill's data-use guardrail allows curriculum guidance and misconception data to shape item design and the wording of next steps, but only internally. Its central sentence reads: "No curriculum, publisher, or research-source attribution appears anywhere in either file or in any chat message." Claude must write original items. Retrieved student-facing text, contexts, and teacher notes are never to be reproduced verbatim.

**Contents of the files.** The skill's cross-cutting checklist keeps the student file spare. It holds the prompts, the choices or response space, and the name/date line, with nothing else added. Neither the student file nor the teacher guide may carry a provenance marker or name a source.

**The closing message.** A plain-language rule governs how Claude hands the work over in Step 7. Formats, file names, templates, and how the documents were made all go unmentioned, and so do the verification pass and whatever it changed. The skill gives a contrasting pair:

- Wanted: "Here's the check and a guide for reading the responses"
- Not wanted: "I've written two HTML files."